**Changing an MCP release after hard freeze, and getting unblocked**

A change to a Model Context Protocol (MCP) release after hard freeze requires approval from the project's technical leadership. Accepting or rejecting a Specification Enhancement Proposal (SEP) rests with the same body, which is also where a blocked release manager can take a decision. Release managers get invitations to its meetings, and it sees that they have the access and resources their work requires. That body is the group of Core Maintainers.